**Q: I'm new to this. Is Claude for Healthcare a collection of separate tools I have to pick from, or one thing?**

It is one plugin. Claude for Healthcare, published in the GitHub repository anthropics/healthcare, bundles skills for payer, provider, pharma and general engineering work into a single package, and it comes with hosted MCP (Model Context Protocol) servers already connected. A skill here is a procedure that Claude reads to carry out a task.

On the question of overhead from carrying all of those skills, the repository's README says: "Skills only load when relevant, so the bundle stays cheap." Someone working only on payer tasks therefore installs the same plugin as someone working on pharma tasks.